Before a release, a QA engineer wants negative tests for his team's MCP server. So far he has one case, a request with the wrong tool name in a header, and he suspects there are more ways for headers to be bad.

For the Model Context Protocol (MCP) Streamable HTTP transport, revision 2026-07-28, the conditions that count as a header validation failure include these three:

- A required standard header is absent: `MCP-Protocol-Version`, `Mcp-Method` or `Mcp-Name`.
- A header carries a value that differs from the corresponding value in the request body.
- A header value contains invalid characters.

He adds tests that drop a required header, tests that change a header so it contradicts the body, and a test with invalid characters in a value. Each should produce `400 Bad Request` with JSON-RPC error `-32020` (`HeaderMismatch`).